A data engineer named Tomás asks Claude Code to make a failing import script run cleanly. After the first edit, he sees Claude change the script again instead of reporting back, and he wonders whether something has gone wrong.

Nothing has. Claude Code works in an agentic loop: gather context, take action, verify the results. The verification step decides what happens next. When the results achieve what the prompt set out to do, Claude finishes and waits for the next prompt. When they don't, it loops back and tries again, continuing until the results are complete and verifiable. The second edit means the first one didn't pass Claude's check against Tomás's goal. He can let the loop continue, or interrupt and steer it at any point.